**Q: In a Claude for Office error paste, the `Request:` values don't match the `Manifest params:` values. That means the user changed something by hand, right?**

Right. `Request:` shows what the add-in actually sent, and `Manifest params:` shows what the deployed manifest carries. Both blocks use the same snake_case key names, so you can diff them directly. According to the `debug` command of the claude-for-msft-365-install plugin, a difference means the user typed override values into the form, while a match means the manifest values went through unchanged. Also look at the `m` key under `Manifest params:`, which is the version tag, for example `unified-1.0.0.11`. If it is below the version you last uploaded, that user is running a stale manifest.